**Sequence: three checks in an nda-review run**

The nda-review skill, from the commercial-legal plugin in Anthropic's claude-for-legal repository, ties several checks to particular moments in an NDA triage. Three of them concern context, scope and audience.

**At the start: matter context.** Claude is told to look at `## Matter workspaces` in the practice-level CLAUDE.md configuration file. In-house users have `Enabled` set to `✗` by default, in which case practice-level context applies and the matter machinery stays invisible. If workspaces are enabled but no matter is active, Claude asks which matter the work is for, and the user either runs `/commercial-legal:matter-workspace switch <slug>` or says `practice-level`.

**Before reviewing NDA-specific provisions: scope.** Claude checks whether the document reaches further than its title. According to the skill, a mutual commercial NDA can conceal:

- standstills and exclusivity
- licensing grants and IP assignments
- non-solicits and non-competes
- rights of first refusal and most-favored-nation clauses
- arbitration or jurisdiction clauses that govern far more than confidentiality disputes

Obligations beyond confidentiality make the rating YELLOW automatically and send the document to an attorney.

**Before producing output: destination.** When the user has named where the result is going, Claude asks whether that place is inside the privilege circle, the recipients for whom the protection holds. Protection is waived by public channels, company-wide lists, the counterparty or opposing counsel, vendors, and, for work product, clients. The plugin's CLAUDE.md holds the canonical version of this rule at `## Shared guardrails → Destination check`.